**If I put a mobile block on an admin's custom role, can they just take it off themselves?**

They can, if they're able to manage roles. On Enterprise plans, where the Claude Mobile app restriction can be attached to a custom role, anyone who can manage roles may remove that restriction, even when it's one that applies to them personally.

The removal does leave a record. These changes appear in your audit logs and in the Compliance API, where a removal shows up as `org_role_permission_removed` and `rbac_role_permission_removed` respectively. So a role-based block on someone who manages roles is something you can monitor, though the role itself won't stop them from lifting it.